**Suppose a failed Claude API response has no retry headers at all. Does the SDK just give up?**

No, it falls back to built-in rules. Without an `x-should-retry` header, the Claude SDK tries again after connection errors, timeouts, and responses with status 408, 409, 429, or anything 500 and above. A 400 or 401 isn't on that list, so it wouldn't be retried. One exception to know: the Go SDK retries some create methods in fewer cases than this.

The wait has a fallback too. Without a `retry-after` header, the SDK applies exponential backoff, with pauses ranging from 0.5 to 8 seconds. When either header is present, it takes priority over the matching default.